**If I register a bucket for EFS today to prepare, does EFS begin using it right away? We're on Google Cloud's Agent Platform.**

Registering the bucket doesn't put it into use. Enterprise Frontier Safeguards (EFS), in beta on Agent Platform, treats these as two separate steps. First, you set the Cloud Storage bucket with the data controls API, a beta API that you call on the Claude API. Second, you opt your Google Cloud project in.

Until that opt-in happens, EFS leaves the bucket unused, even though the setting is in place. The opt-in procedure is in the setup guide that your Anthropic account team gives you, so get that guide before you plan the rollout.